CMEK (customer-managed encryption keys) changes which Claude Code features a Claude Enterprise organization can use. Claude Code on the web is off: members can't start new sessions, even if an owner turns the product on. Code Review is off and doesn't run on pull requests. Claude Code Desktop is off by default, but an owner can turn it on for local sessions on the Claude Code page under **Organization settings** in claude.ai.